Buy-in from reviewers is earned before any modernized code reaches them, according to Anthropic's forward deployed engineers. Their advice is to involve the developers, user groups, and business leads who rely on a codebase during the design of the agentic workflow and of the "certificate," the set of conditions each change has to pass. The people who will review and promote changes should help write that certificate, since their expertise shapes what it measures. The guidance appears in the September 23, 2026 article "How to prepare for AI-driven code modernization projects."